**`prompt.id` in Claude Agent SDK telemetry**

`prompt.id` is the tag on the OpenTelemetry events that the Claude Agent SDK emits when telemetry is enabled. Every tool call and every API request produces an event carrying it, so all of that activity can be correlated back to the prompt that originated it. The export can be pointed at an existing Grafana, Datadog, Honeycomb or Langfuse stack.